Tomás leads the platform team at a game studio that opens a fresh Anthropic workspace for each new title. Reviewing an automated login, he sees it lists only two workspaces, yet it seems to work in a third one created last month.

He should check `applies_to_all_workspaces`, a boolean that the `anthropic_federation_rule` data source in the Anthropic Terraform provider (public beta) exposes. A federation rule binds an external OIDC identity to Anthropic. When this attribute is true, the rule is enabled for every workspace in the organization, including ones created after the rule. In that case `workspace_ids` is ignored at exchange time, although the list may still be non-empty, so the two entries he sees do not limit the rule.

```hcl
output "all_workspaces" {
  value = data.anthropic_federation_rule.studio.applies_to_all_workspaces
}
```

The target service account must still be a member of whichever workspace the token is scoped to.